Graham, a finance manager at a cookware brand, asked the same revenue question twice in one week and got two different totals. His company has its own definition of revenue and leaves certain orders out, and he suspects those rules were not followed the same way both times.

Polar has a name for this: the "different answer every time" problem. In the Claude marketplace listing for the Polar Analytics plugin, the company claims to eliminate it. The stated method is to apply three things to every query: the brand's business definitions, its exclusions and its attribution logic, meaning the way it assigns credit for sales.

For Graham, the key words are "every query." If his definition of revenue and his excluded orders are applied each time a question is asked, repeated questions are calculated under the same rules. The promise to eliminate the problem is Polar's own claim.